A trial database is locked for analysis once monitoring is complete and every query has been resolved, and it goes live after user acceptance testing. Queries come from two places: the system raises automated ones, and the monitor raises manual ones. In response, the site supplies a correction or an explanation, after which closure falls to the monitor or the data manager. This sequence is the data management process that Anthropic's clinical-trial-protocol skill (GitHub repository anthropics/healthcare) prescribes for protocol Section 10.9.